Diego wrote a library's room-booking server, and his unit tests confirm that it asks for a time slot partway through a tool call. His tests feed it canned replies, though, and he has never seen what a patron would see in Claude.

His server uses MCP elicitation, which lets a remote MCP server show the person a form or a link during a tool call. To test it in Claude, he can add the server as a custom connector and watch a real call.

On specification version 2026-07-28, chat conversations in claude.ai and the Claude desktop and mobile apps show requests when the call declares `elicitation` in `params._meta["io.modelcontextprotocol/clientCapabilities"]`, so he should check that value on each `tools/call`. His server must also list `2026-07-28` in `supportedVersions` when answering `server/discover`. Before testing on a phone, he should update the app, because older mobile versions don't always show a request.